An IT administrator at an architecture firm is rolling out Claude Desktop on 3P (third-party) to forty laptops. So far she has walked from desk to desk to set each one up, and she wants to know where settings can be defined centrally.

Managed configuration in Claude Desktop on 3P is made of keys, and a key can reach the app in three standard ways. She can set it in an MDM (device management) profile, write it in the local configuration file, or have a bootstrap server return it. These routes apply unless a label on that key's entry says otherwise, so she checks each key for one. Some keys also carry an "Admin Console" badge, which marks a key that works with Admin Console deployments as well. For example, `inferenceModels` has the badge and `modelCatalogUrl` does not.